An astronomer wants to run her observation-log MCP server on her own laptop, and she wants it to stop at once with a clear message if she forgot to set her API key.

The example server in the Node/TypeScript guide of Anthropic's mcp-builder skill (anthropics/skills repository) does both. The guide covers only projects already on v1 of `@modelcontextprotocol/sdk`. For local use the example runs over stdio, meaning standard input and output: it creates a `StdioServerTransport` and passes it to `server.connect`. Status messages are written with `console.error`. Before connecting, the function checks the required environment variable and calls `process.exit(1)` if it is missing; the example's HTTP startup function makes the same check.

```typescript
import { StdioServerTransport } from "@modelcontextprotocol/sdk/server/stdio.js";

async function runStdio() {
  if (!process.env.EXAMPLE_API_KEY) {
    console.error("ERROR: EXAMPLE_API_KEY environment variable is required");
    process.exit(1);
  }

  const transport = new StdioServerTransport();
  await server.connect(transport);
  console.error("MCP server running via stdio");
}
```